**Code review question: a colleague's script creates Claude Managed Agents environments with only `"type": "cloud"` in the config. He says new environments start locked down because that's what he saw in the Console. Is he right?**

He is right about the Console and wrong about the script. In Claude Managed Agents (beta), the Claude Console's form for creating an environment opens with **Limited** selected and nothing else allowed. An API create request has the opposite default: when `networking` is omitted, the environment gets `unrestricted`, which means full outbound access except for a general safety blocklist. Ask him to state the mode in every API request. In the Python SDK:

```python
environment = client.beta.environments.create(
    name="locked-down",
    config={
        "type": "cloud",
        "networking": {"type": "limited"},
    },
)
```

With `limited` and no other networking fields, the sandbox is allowed no hosts.